**Building a dropdown that offers only valid levels**

Mei is adding an effort dropdown to a legal-drafting tool built on the Claude API. The list of levels is fixed in her code, whichever model the user has selected, and she wants it to follow the model.

The Get a Model endpoint of the Claude Models API, `GET /v1/models/{model_id}`, reports support level by level. In its example response, `capabilities.effort` has an overall `supported` flag and a separate flag for each of five effort levels: `low`, `medium`, `high`, `xhigh` and `max`.

```json
"effort": {
  "high": {"supported": true},
  "low": {"supported": true},
  "max": {"supported": true},
  "medium": {"supported": true},
  "supported": true,
  "xhigh": {"supported": true}
}
```

Mei shows the dropdown when `capabilities.effort.supported` is `true` and includes each level whose own flag is `true`. Her loop skips the `supported` key, since it sits beside the levels but is not one.